**Q: I'm halfway through my billing month on Claude Max and want to jump to Ultra. How does the charge work, and what happens to the API credits I already claimed?**

Upgrading from Claude Max to Ultra is charged on a prorated basis, covering the remainder of your current billing cycle. The monthly Claude API credits adjust too. If you've claimed them, you receive prorated credits right away when you upgrade, and from then on you get the higher amount each billing cycle. One exception concerns subscriptions bought through Google Play: there, upgrading charges the full price of the new plan, and the unused value of your old plan becomes extra days.